**Q: macOS, Zsh, nvm. Claude Code npm update fails with `ENOTEMPTY`. Exact cleanup commands?**

These work on macOS and Linux. Remove the package directory, then the leftover temp directories:

```bash
rm -rf "$(npm root -g)/@anthropic-ai/claude-code"
rm -rf "$(npm root -g)/@anthropic-ai/.claude-code-"*
```

A `no matches found` message from Zsh on the second command means there were no leftovers to remove.

Since you use nvm, compare paths first. Both commands locate your global package directory with `npm root -g`. If the directory on the `npm error path` line isn't under what `npm root -g` prints, which can happen after switching Node versions, delete the directories the error names instead. Afterwards reinstall Claude Code (with the npm 12 fix if you're on npm 12) and confirm with `claude --version`.